A network administrator's firewall blocks `api.anthropic.com`, and her company's third-party (3P) deployment of Claude Desktop is not picking up new versions. She wants updates to arrive without opening that host.

The setting for this case is `updateViaUpdatesHost`, added for 3P deployments in Claude Desktop v1.26832.0 (2026-08-06). Its default is `false`. Once it is `true`, the app reads its update feed from `releases.claude.com`. That host serves only the desktop update check and carries no model API, so a network that blocks `api.anthropic.com` can still receive updates.

The setting moves only the feed. Installer downloads continue to come from `downloads.claude.ai`, so the administrator needs both `releases.claude.com` and `downloads.claude.ai` reachable from the computers that run the app.